An administrator who wants Claude API access tokens to expire sooner for an Idira Secure Workload Access (SWA) workload makes the change on the federation rule. Under Workload Identity Federation, the workload trades its JWT-SVID identity token for an Anthropic access token, and the rule can limit how many seconds that access token lasts, although other factors limit the lifetime as well. The setting, shown here with a value of 600, is `token_lifetime_seconds`:

```json
"token_lifetime_seconds": 600
```